**Q: What does "initial posture" mean in the litigation-legal plugin's intake, and how much do I have to write?**

It amounts to one paragraph. Initial posture is the tenth and last step of the `/matter-intake` skill in the litigation-legal plugin (anthropics/claude-for-legal), and it produces a one-paragraph theory of the matter. The theory answers three questions: "What's our story?", "What's theirs?" and "What's the pivot fact?" It then sets a starting stance from four values:

```
fight | settle | investigate | wait
```

The paragraph is written into the Initial theory part of the matter's `matter.md` file, where it is treated as a working hypothesis to be confirmed with outside counsel before any filing or material communication that assumes that framing.